**Do I have to wait until somebody invites Claude Tag to a channel before I can kick it out, or can I block it up front?**

You can block it in advance, in two ways. A Blocked channel pattern, found in the Advanced settings, keeps Claude Tag (Claude working in your Slack channels) out of every matching channel, even if a member invites it. For a single channel, that channel's own `Enable Claude Tag in this channel` switch has the same effect.

Confining Claude Tag to a chosen set of channels is a related but separate goal, covered by the docs' steps for limiting it to specific channels. On a Team plan, blocked channel patterns are the fence you use for that.